# Four mistaken beliefs about `allowed_hosts`

In Claude Managed Agents (beta), a cloud environment with `limited` networking uses `allowed_hosts` to name the hosts its sandbox may contact. The field both grants more and controls less than developers often assume.

**"Listing a domain covers the whole site."** Matching is narrower than that. `example.com` does not admit `www.example.com`, and `*.example.com` admits all subdomains while excluding `example.com`. Reaching both takes two entries.

**"If I list the registries myself, `packages` will work."** The `packages` field installs software before the agent uses the sandbox, and under `limited` networking it requires `allow_package_managers` set to `true`. This Python SDK request is rejected with a 400 error although the Python registry hosts are present:

```python
environment = client.beta.environments.create(
    name="rejected-config",
    config={
        "type": "cloud",
        "packages": {"pip": ["pandas"]},
        "networking": {
            "type": "limited",
            "allowed_hosts": ["pypi.org", "files.pythonhosted.org"],
        },
    },
)
```

Adding `"allow_package_managers": True` inside `networking` supplies the missing setting.

**"An allowed host is download-only."** The environment checks the host and ignores the operation. A command can run `git push` or publish a package to an allowed host, using any credential that it supplies.

**"Adding a Go service to the list unlocks it fully."** Go's module services and sites are the exception to the previous point. `proxy.golang.org`, `goproxy.io` and `go.dev` are examples that accept only some `GET` and `HEAD` requests under `limited` networking, listed or not. In addition, `proxy.golang.org` and `sum.golang.org` give full service to most modules from well-known public hosts such as `golang.org`, `k8s.io` and `github.com`. Anthropic keeps that list of module hosts, and no `allowed_hosts` entry extends it.